Why would Claude Opus 5.6 leave a direct question unaddressed? Picture a history about a recipe app's data model whose final message asks for Recipe field names, submitted along with an instruction to summarize. What comes back lists the agreed entities (Recipe, Ingredient, Step, RecipeIngredient) and records that field names were requested, without supplying any. The call was an on-demand compaction request, a Claude API beta operation under `compact-2026-09-04` that is kept separate from the conversation's turns and generates no reply.